**An agent with an editing tool that offered advice**

Giving Claude a tool that edits files does not guarantee that a softly worded prompt leads to an edit. Asked to "suggest some changes," Claude 4.6 and later models will sometimes describe improvements and stop there, although the user may have hoped to see them applied. Telling Claude plainly to make the change, or naming the tool it should use, helps. The trait behind this behavior is precise instruction following, which Claude's latest models are trained for.